**What topics did Anthropic list for Code with Claude Tokyo, and was anything about the models themselves on there?**

Anthropic's page for Code with Claude Tokyo, the developer event scheduled for 10 June 2026, named three topic areas: Research, Claude Platform and Claude Code. The models themselves fall under Research. Anthropic described that area as covering what today's models can do and where they are headed, and the presenters are the Anthropic researchers and engineers who build those models. The other two areas concern how teams work with Anthropic's products: Claude Platform deals with building production-grade agents, and Claude Code deals with running Claude Code at scale.